**If an organization has zero data retention for Claude Code, does that block Claude Sheets? And if it doesn't, I take it the sheets fall under ZDR automatically?**

Neither is the case. In organizations with zero data retention (ZDR) for Claude Code, Claude Sheets, the beta spreadsheet built into Claude, is available in chat and in Cowork. However, Claude Sheets isn't covered by zero data retention, so having ZDR for Claude Code doesn't extend it to the sheets that people create in chat or Cowork. Claude Sheets also isn't available in Claude Code itself. On Team and Enterprise plans, Owners and Primary Owners can turn Claude Sheets on or off in Organization settings > Artifacts, under Templates.